`sub`, as it appears in an identity token that Google signs for a Google Cloud workload, is the numeric unique ID of the workload's Google service account, for example `104892101234567890123`. The number is opaque and has no stable prefix, so its leading digits are not a reliable basis for matching. This matters in Workload Identity Federation (WIF), where the workload exchanges that token for a short-lived Claude API access token and an Anthropic federation rule checks the token's claims. The gcloud CLI prints the ID:

```bash
gcloud iam service-accounts describe inference-worker@my-project.iam.gserviceaccount.com --format='value(uniqueId)'
```